**How do I attach an explanation when my hook blocks a skill's command? Mine sometimes shows up and sometimes doesn't.**

With Claude Code's `PreSkillShellCommand` hook (v2.1.332 or later), which runs before shell commands that execute while a skill loads, the place for the reason depends on how you block:

* Exiting 2: write the reason to stderr.
* Returning `permissionDecision`: set `permissionDecisionReason`.
* Returning a top-level `decision`: set `reason`.

If the field is right and the reason still goes missing, check whether Remote Control was connected. While it is, the hook continues to block the command, but neither you nor Claude sees the reason. You can find it in the debug log.